**Agent Proxy forwarding without a credential**

Agent Proxy, the network boundary around a Claude Tag sandbox, forwards a request without a credential in two cases. In the first, the destination is an allowed domain that applies to the channel, the HTTP method and path are ones its domain entry allows, and it either matches no credential or takes priority over one. In the second, the network access setting of the environment that the scope's sessions run on allows the host, and no domain entry limits that host.